Users API → Webhooks is the skill chain that the Zoom plugin's webhooks subscriptions reference assigns to user lifecycle tracking. A skill chain there is a workflow that combines Zoom API calls with Zoom webhooks. In this one the integration creates a user and subscribes to user events, a category that includes `user.created`, `user.updated` and `user.deleted`. The Zoom plugin is partner-built and sits in Anthropic's `knowledge-work-plugins` GitHub repository.